**A colleague's note just says "set content mode to content" for our Claude tracing. We use Ruby. What do I actually type?**

Content mode is an OpenTelemetry setting on the Anthropic Ruby SDK client, and it is nested two hashes deep. The `open_telemetry:` option of `Anthropic::Client.new` holds a `traces:` hash, and that hash holds the `content_mode:` key. The value is written as a Ruby symbol, `:content`.

```ruby
client = Anthropic::Client.new(open_telemetry: {traces: {content_mode: :content}})
```

The piece your colleague means is `traces: {content_mode: :content}`. If your client also passes a tracer provider, keep `tracer_provider:` as a sibling of `traces:` directly under `open_telemetry:`, and keep `content_mode:` inside `traces:`.